**Mixed products get several classifications**

Promptable and non-promptable are properties of individual offerings on Claude Platform, and each offering within a product is classified separately. Promptable means that end customers (your own customers) give Claude open-ended instructions and get open-ended output, and non-promptable means that one or both are reliably limited. In a product that contains a fixed recap and an open chat, the chat is promptable even though the recap isn't. The limits on the recap don't carry over to the chat.